**Has the score really stopped moving?**

Accuracy on a Claude app's eval barely shifted in rounds five and six, and quitting looks tempting. That evidence is too thin: a third consecutive round with a gain under the agreed threshold is the minimum. The threshold, called delta, has its own requirement. It has to exceed the eval's measured noise floor, the amount scores vary by chance, or the stopping test cannot trigger honestly. When both conditions hold, with at least three low-gain rounds in a row (K >= 3), the `/claude-api hillclimb` workflow calls the result a plateau.